`fromEnv()` is how the Java SDK for the Claude API picks up the access token that `ant auth login` saved on your computer. In general, a Claude SDK client created with no arguments uses that token automatically, and `fromEnv()` is the Java form of this.

The sign-in is skipped when `ANTHROPIC_API_KEY` is set: the SDK uses that variable and doesn't look for a CLI sign-in. A credential that your code passes to the SDK takes precedence over the variable.